**Q: Where is `prefix_mismatch_behavior: "error"` actually useful? We finished our preserved-thinking cleanup and want a regression test.**

It belongs in CI. On Claude API models with preserved thinking, such as Claude Mythos 5.2, each `thinking` block is checked against the prefix that produced it: the `system` prompt, the `tools` and every earlier message. The `"error"` value turns a mismatch into a failed request.

Keep one multi-turn capture for each traffic class, meaning each distinct kind of conversation your product serves, and replay them in the build with `"error"` set. If someone later adds code that re-renders the system prompt or trims old tool results, the replay fails and so does the build. The production value is a separate, final decision.